**Pacific Community Ventures already runs its internal knowledge base on Claude, doesn't it? What's it planning after that?**

As of June 2026 the knowledge base was a wish. Chief Data Officer Sachi Shenoy said she would love to build one with Claude, so that everyone at Pacific Community Ventures (PCV) can self-serve when they need a historical data point or a statistic for a report. Much of that information sits in staff members' heads, she noted. CEO and President Bulbul Gupta named a bigger goal PCV is building toward: a national financial model designed for underserved entrepreneurs and communities, built from the data of community development financial institutions across the country rather than borrowed from anyone else.